**Q: We're adding moderation controls to our Windows app built on the Zoom Video SDK. How do we kick someone out or hand the host role to another person?**

Those admin actions belong to `IZoomVideoSDKUserHelper`, which `getUserHelper()` on the `IZoomVideoSDK` object returns. As documented in the Windows API reference of the partner-built Zoom plugin in `anthropics/knowledge-work-plugins`, `removeUser(user)` kicks a user from the session and `makeHost(user)` transfers the host role. The helper also manages the manager role: `makeManager(user)` promotes a user and `revokeManager(user)` demotes one. Renaming is done with `changeName(user, name)`. All five methods return a `bool` rather than the `ZoomVideoSDKErrors` value that many other SDK calls return.